**Q: We moved from a 200K model to Sonnet 4.6 with 1M context. Does that mean our agent's context fills up more slowly now?**

No, it accumulates at the same rate. Sonnet 4.6 and Opus 4.6 provide a 1M-token context window, and the headroom has real benefits: more verbatim detail can stay in context, and lossy operations such as compaction (replacing earlier turns with a summary) can be spaced further apart. But the working set, meaning what's in the window at a given moment, fills with stale tool results just as fast on a 1M-token model as on a 200K one. The difference is where the hard limit sits, so your agent gathers the same clutter and simply reaches the wall later.